**Is the Anthropic SDK enough to bridge MCP tools into my sandbox worker, or do I need more packages?**

You need an MCP (Model Context Protocol) SDK next to it. For self-hosted sandboxes in Claude Managed Agents (beta), the Anthropic SDK offers client-side MCP helpers, which turn a server's tools into runnable tools of the kind the worker accepts. Install the MCP SDK for your language as well.

Python:

```bash
pip install "anthropic[mcp]" "mcp>=1.24"
```

TypeScript:

```bash
npm install @modelcontextprotocol/sdk
```

Go:

```bash
go get github.com/modelcontextprotocol/go-sdk
```

The Python command has two parts: the `mcp` extra on the `anthropic` package, and the `mcp` package at version 1.24 or later.